Finding a piece of company information often means opening the email client, then the chat app, then the document store, then the wiki. A plugin in the Claude marketplace is meant to remove that switching between apps by putting the search across all of a company's tools in one place. The plugin is called Enterprise Search, and its listing names email, chat, documents and wikis as places where it can find things.